**Visuals that Claude generates for one question**

Weather and recipe widgets in the Claude apps draw on a fixed data source, but another kind of visual has no such source behind it. How it is laid out, how its logic runs and how a person interacts with it are all produced by Claude to fit the question at hand. A flowchart that explains how something works is one example. These purpose-built diagrams, charts and interactive elements are named custom visuals, and they are in beta, limited to web and desktop.